The finance partner for a software team notices that a week of simple cleanup work cost more than expected and asks the developers whether a cheaper option would have hurt the results.

Lydia Hallie's July 7, 2026 article on Claude Code says it generally would not. On routine work at the same effort level, the setting for how much work Claude does, a larger and a smaller Claude model will both generally get it right. The larger model costs more for two reasons: it consumes more tokens, the pieces of text it generates, on extra verification steps, and each token has a higher price.

That is why, according to Hallie, dropping to the smaller model for routine stretches saves real money at no quality cost. The claim covers routine work; she notes that harder, multi-step tasks follow a different equation.